**My cron job runs the Linked billing refresh sample every 15 minutes. Good enough?**

No, run it more often than every 10 minutes per customer. Anthropic's full refresh sample for Claude Platform OAuth Linked billing (beta) refreshes when the access token has less than 10 minutes left (`REFRESH_MARGIN_SECONDS = 600` in Python), and a 15-minute schedule can skip that margin.

Two safeguards guard against sending a refresh token twice. The sample holds a per-customer lock from reading the stored tokens until the new ones are stored. It also marks the stored tokens `on_hold` before the refresh token leaves the process, so a crash can't lead to a second send. That lock doesn't reach other replicas; a shared one is yours to add.